Prompts and responses on Claude Platform can be checked for misuse without any `anthropic_access` event appearing. Those Access Transparency events mark views by someone at Anthropic, and this particular check is done entirely by machines, with no human seeing the content. It applies to all workspaces on Anthropic-managed storage and to all workspaces with Enterprise Frontier Safeguards, while workspaces on Legacy Zero Data Retention (Legacy ZDR) are left out. Anthropic calls the systems that perform it automated safety monitoring.